Volunteers maintaining a food-bank shift scheduler for iOS 27 follow one rule before adopting a library: someone reads the code, runs a working sample, and records the terms of use. They want Claude to draft shift reminders through Apple's Foundation Models framework.

The library in question is `ClaudeForFoundationModels`, the Swift package known as Claude for Foundation Models. It is licensed under Apache 2.0. Its source and a runnable example are on GitHub at https://github.com/anthropics/ClaudeForFoundationModels, the same address that goes into `Package.swift`:

```swift
dependencies: [
  .package(url: "https://github.com/anthropics/ClaudeForFoundationModels.git", from: "0.1.0")
]
```

The package is in beta, requires Xcode 27 (beta), and its APIs might change during the beta. The license covers the package itself; usage of Claude is billed to the organization's Anthropic account at standard API pricing, which requires an available credit balance or an active billing method.